Faster routine analysis, smoother preparation for client meetings and help with recurring tasks are the gains that one Claude marketplace listing says financial advisors can get by linking their Flourish data to Claude. These are the listing's own claims. They come from the page for Flourish Financial, which describes the Flourish MCP Server, the server through which Claude works with Flourish client data.